**Q: Our PM wants to tag some Claude API latency changes as "free, can't affect output" in the ticket. Is that wording accurate?**

Not before the eval has run. In `/claude-api latency-optimize`, the claude-api skill's latency workflow, "adds no cost" is a statement about dollars and says nothing about answers. No change may be described as free, safe or unable to change answers until the project's eval, its quality check, says so.

If your project has no eval, the wording has to be weaker still. Every change is only a proposal, and any timings are labeled "quality not checked". An accurate ticket in that situation would read something like "proposal, adds no cost, quality not checked".